**Returning a file that an MCP client may cache for one minute**

A Model Context Protocol (MCP) server on the 2026-07-28 schema can send back a Rust file and hint that the client may cache it for 60000 milliseconds, reusing it only within the same authorization context. It expresses those hints as `"ttlMs": 60000` and `"cacheScope": "private"`. The file's URI, MIME type and text form one entry in the `contents` array. This is the response to a `resources/read` request:

```json
{"jsonrpc": "2.0", "id": "read-resource-with-ttl-example", "result": {"resultType": "complete", "contents": [{"uri": "file:///project/src/main.rs", "mimeType": "text/x-rust", "text": "fn main() {\n    println!(\"Hello world!\");\n}"}], "ttlMs": 60000, "cacheScope": "private"}}
```